**Q: Hi! Just started exploring the activity feed for our Claude.ai chats. What events exist for a conversation's life, and would a rename count as a settings change?**

A rename falls under `claude_chat_updated`, which records an update to a chat's metadata, such as its name or model. The Claude Compliance API (`GET /v1/compliance/activities`) uses a separate type, `claude_chat_settings_updated`, for a user updating a conversation's settings. The other lifecycle types are `claude_chat_created`, `claude_chat_viewed`, `claude_chat_deleted` and `claude_chat_tags_updated`, the last of which covers tag values being set, changed or removed. Two types report failures: `claude_chat_access_failed` when a user was denied access to a conversation, and `claude_chat_deletion_failed` when a request to delete one failed.